# Worked example: a research group picks its Claude tools

A five-person research group lists four needs and matches each to a Claude product or feature.

**1. "We have a stack of papers to review and a dataset to analyze."**
The match is Claude Science. It exists for analyzing literature and data, and it runs literature reviews, data analyses, and computational workflows in Claude.

**2. "Our summaries follow a house format, and Claude should follow it too."**
This calls for a skill. Skills teach Claude to do a task your way through reusable instructions, scripts, and resources, which Claude loads when relevant. The group writes down its format once as a skill.

**3. "Reviewer comments arrive in Outlook, and drafts live in OneDrive."**
The group lead wants to ask about these in a Claude chat, so the Microsoft 365 connector fits: it brings a person's Microsoft 365 data into chat. It does not place Claude in the Office apps. Had she wanted Claude inside Word or Outlook itself, the right product would be Claude for M365.

**4. "Everyone in our Slack channel should be able to follow and redirect Claude's work."**
Claude Tag covers this. With it, Claude joins Slack channels as a teammate, and all five members can see the work, steer it, and hand over new tasks. A Slack connector serves a different need, which is letting Claude see someone's Slack messages.